**My ECS task for Claude apps gateway dies with `ResourceInitializationError` and there isn't a single gateway log line. Where do I look?**

The task is stopping before the gateway gets to log anything, and there are two possible causes. Either the ECS execution role can't read the AWS Secrets Manager secrets, or the private subnets have no network path to Secrets Manager or Amazon ECR.

For the permissions cause, grant `secretsmanager:GetSecretValue` to the execution role on the ARNs of the three `gateway-` secrets. The grant belongs on the execution role specifically. If that permission is already in place, look at egress: the subnets need a NAT gateway or, without one, interface endpoints for Secrets Manager, ECR, and CloudWatch Logs plus an S3 gateway endpoint.